**What to say when a pause ends**

A logistics dashboard has Claude start route optimizations that take a while. When Claude asks to pause, the developer isn't sure what text to send back and returns "ok" every time.

With async tools on the Claude Messages API, on a supporting model, each call to the `wait` tool gets a `tool_result`. Anthropic's Python example picks one of three texts. Here `late_results` holds final results of finished background calls, `running` tracks unfinished ones, and `held_seconds` is the length of the hold:

```python
if late_results:
    wait_answer = "A result arrived."
elif running:
    wait_answer = f"No news. The wait ended after {held_seconds} seconds."
else:
    wait_answer = "No call is running."
```

Order matters: wait calls are answered after every new call in the response has started. An optimization launched in that same response is thus already in `running` when the text is chosen.